**When I stream from Claude, I concatenate the thinking text myself and save that. Is there a safer way to build the message I send back?**

Yes: let your Claude API SDK's final-message helper assemble it, so that every thinking block retains its `signature`. In a stream, the block opens with an empty signature, and the real value comes later in its own `signature_delta` event. Code that collects only `thinking_delta` text never captures it. The signature matters because it holds the encrypted full thinking, which the API uses to verify that Claude wrote the block and to restore the reasoning on later requests. Once the helper gives you the final message, add its `content` to `messages` unchanged as one assistant message.